**Raising review coverage when the pipeline has only one stage**

A team whose code-review pipeline makes a single model call may wonder whether coverage-oriented prompting is open to it, since that language mentions later verification. It is. With Claude Sonnet 5, the prompt that asks for all issues, including uncertain and low-severity ones, is usable whether or not a verification stage has been built. Separating the two jobs is still often beneficial, with confidence filtering happening outside the step that finds bugs. The prompt in question is the one beginning "Report every issue you find."